Giving the Slack app a different name, enforcing how long a session may run, capping what a single user can spend, and running on a third-party deployment have one thing in common: none of them is an available control in Claude Tag. An admin planning to bring Claude into Slack on a Team or Enterprise plan should plan without these four, and other unavailable controls exist beyond them.